A quantified figure is one accepted fix for "huge" or "tons of" in investment banking writing; the word-level alternatives are "significant" for "huge" and "substantial" for "tons of". For "a bunch of", the listed replacements are "multiple" and "numerous". This treatment of casual size and quantity words appears in the IB Terminology Reference, which the ib-check-deck skill includes in the pitch-agent plugin of anthropics/financial-services.